**Q: Must `issuer_url` be reachable from the internet for Claude Workload Identity Federation? Ours isn't, and I assumed keys always come from there.**

That depends on the issuer's `jwks.type`. In the `explicit_url` and `inline` modes, Anthropic uses `issuer_url` only for comparison with the JWT's `iss` claim, not to fetch keys.

With `explicit_url`, Anthropic never connects to `issuer_url` and fetches the JWKS (the public key set) straight from `url`:

```json
{ "type": "explicit_url", "url": "https://..." }
```

This fits an identity provider with no discovery document, or one whose discovery is internal-only while its JWKS is publicly reachable. With `inline`, you supply the keys and Anthropic makes no outbound request. Either way, `iss` must still equal `issuer_url` byte for byte.